A skill, in Claude Cowork, teaches Claude a procedure that a team uses, such as how it builds a report, formats a deck or runs an analysis. Anthropic says users working with Claude Fable 5 don't need to state which skills to use or in what order. A request like "put together the quarterly review the way we always do it" is enough, and Claude Fable 5 picks the right skills at the right moment. Anthropic describes this as delegating the procedure.